**Q: The example workflows for the Claude Code GitHub Action use an API key. I pay for a Claude subscription instead. What do I change?**

One line. In the Action's step, swap the `anthropic_api_key` line for `claude_code_oauth_token`.

Before:

```yaml
- uses: anthropics/claude-code-action@v1
  with:
    anthropic_api_key: ${{ secrets.ANTHROPIC_API_KEY }}
```

After:

```yaml
- uses: anthropics/claude-code-action@v1
  with:
    claude_code_oauth_token: ${{ secrets.CLAUDE_CODE_OAUTH_TOKEN }}
```

The `CLAUDE_CODE_OAUTH_TOKEN` secret holds an OAuth token that you generate by running `claude setup-token` locally. It is available on Pro, Max, Ultra, Team, and Enterprise plans. The token is tied to the subscription of the person who generated it, so avoid it for a secret shared across an organization's repositories.